**What a screened stock's write-up contains**

Why is this stock mispriced, what is the market missing, and which catalyst will realize the value? A thesis of 3-5 bullets answers those questions for each idea that clears a screen. Above it sit a heading (company name, long or short, one-line thesis) and a peer table of six metrics: market cap, next-twelve-months (NTM) EV/EBITDA and P/E, revenue growth, EBITDA margin and free cash flow yield. Below it are the risks that would make the idea wrong and next steps, like an expert call, deep-dive diligence or a full model. Claude gets this format from the idea-generation skill in anthropics/financial-services.